**Q: Checking my understanding: inventory lookups and fulfillment questions both go to the same skill in NetSuite SuiteSkills?**

That's correct. Both belong to `netsuite-suiteskills-operations`, the skill in the NetSuite SuiteSkills plugin (listed in the Claude marketplace) that is used for Inventory and Operations work. For fulfillment, its description names Fulfillment performance insights. For inventory, it includes NetSuite Inventory Availability Lookup, Inventory Exceptions Review, Transaction Inventory Impact and Inventory movement insights. The operations skill is one of five in the plugin, alongside skills for customers and sales, finance, onboarding and workforce.